**Report by project tag and report with chat and session tags**

A report by project tag, in the Usage and Cost Analytics API, counts project tags and nothing else. A report with chat and session tags (beta, for eligible Claude Enterprise organizations) also counts tagged chats and sessions outside projects. Suppose a project costing $200 USD and a chat outside it costing $50 USD both have `cost_code` set to `CC-4410`:

| Report | Total for `CC-4410` |
| --- | --- |
| By project tag | $200 USD, with the rest listed under no value |
| With chat and session tags | $250 USD |